# Troubleshooting: error codes differ after moving to MCP 2026-07-28

These entries cover Model Context Protocol (MCP) clients and servers that moved to the 2026-07-28 revision of the specification.

**A missing resource no longer produces `-32002`.** The revision changed the resource-not-found code to `-32602` (Invalid Params) so that it aligns with the JSON-RPC specification (SEP-2164). A handler that matches only `-32002` needs updating.

**Code written against a draft of this revision matches the wrong numbers.** Three codes from earlier drafts were renumbered before release:

| Error | Draft code | Code in 2026-07-28 |
|---|---|---|
| `HeaderMismatch` | `-32001` | `-32020` |
| `MissingRequiredClientCapability` | `-32003` | `-32021` |
| `UnsupportedProtocolVersion` | `-32004` | `-32022` |

The move followed a new allocation policy for the JSON-RPC server-error range. Codes `-32000` through `-32019` are legacy: existing SDK usage is grandfathered, and no new codes go there. Codes `-32020` through `-32099` are reserved for the MCP specification. The schema also gained `HeaderMismatchError`, which until then appeared only in the prose about transports.

**Error `-32042` never arrives.** `URLElicitationRequiredError` (`-32042`), introduced in 2025-11-25, was removed. Servers return an `InputRequiredResult`, an interim result that asks the client for more input, where they used to send that error. The `notifications/elicitation/complete` notification and the `elicitationId` field of URL mode elicitation requests were removed with it (SEP-2322).

**A Streamable HTTP request returns 404 or 400.** SEP-2575 assigned HTTP statuses to protocol errors on this transport. A server MUST answer `404 Not Found` when it does not implement the method. It MUST answer `400 Bad Request` when a required `_meta` field is absent or when the request needs a client capability that was not declared.